**Mismatch error on a retry that continues the response**

The message below has a specific reading when a fallback credit retry (Claude beta `fallback-credit-2026-07-01`) includes the refusal's partial response:

```text
fallback_credit_token: request body (including render-shaping fields such as tool_choice/thinking) does not match the original refused request
```

In that case the appended assistant content may be what fails to match, or it may not be accepted. The token doesn't have to be given up. Take the assistant message out and resend the request with the same token attached.